# Lab Exercise: Vary One Agent Skills Request in Three Ways

In this lab you start from a Python request that uses Anthropic's `pptx` Agent Skill and change one part at a time. An Agent Skill is a folder of instructions, scripts and resources that runs through the code execution tool.

```python
client = anthropic.Anthropic()

response = client.messages.create(
    model="claude-opus-5-6",
    max_tokens=4096,
    container={
        "skills": [{"type": "anthropic", "skill_id": "pptx", "version": "latest"}]
    },
    messages=[
        {"role": "user", "content": "Create a presentation about renewable energy"}
    ],
    tools=[{"type": "code_execution_20250825", "name": "code_execution"}],
)
```

**Task 1: Switch the Skill.** Replace `pptx` with `xlsx`, `docx` or `pdf`, and rewrite the user message to match. Leave `type` as `anthropic`, since Anthropic builds and maintains all four and offers them to all users.

**Task 2: Reason about the version.** What format could replace `latest`? For an Anthropic Skill the answer is a date-based version such as `20251013`. A value such as `skver_01AbCdEfGhIjKlMnOpQrStUv` is the version ID format of custom Skills, which accept `latest` as well.

**Task 3: Change the model.** Besides `claude-opus-5-6`, Agent Skills through the API support `claude-opus-5-5`, `claude-opus-5`, `claude-opus-4-8`, `claude-opus-4-7`, `claude-opus-4-6`, `claude-opus-4-5-20251101`, `claude-sonnet-5-6`, `claude-sonnet-5-5`, `claude-sonnet-5`, `claude-sonnet-4-6`, `claude-haiku-5-5`, `claude-haiku-4-5-20251001`, `claude-fable-5-2`, `claude-fable-5-1`, `claude-fable-5`, `claude-mythos-5-2`, `claude-mythos-5-1`, `claude-mythos-5` and `claude-mythos-preview`. Pick one and set `model` to it.

Keep the `tools` line in all three variations, because a request that uses Skills must include the code execution tool.